To check the argument that a worker actually wrote, the judge builds a new question from the answer file with `cat` and `sed`, so the text is verbatim and neither retyped nor paraphrased. The checking worker examines every inference in turn and closes with an explicit verdict on whether the claim is proved exactly as stated. When the verdict is positive, the ledger gains a PROVED line tagged [AUDIT], giving the query's locator and the number of the certified [GOAL] entry. In `/math-proof:siege`, from Anthropic's math-proof plugin, this is a verify query, and it counts among the round's attempt queries.